**New warnings and notices in Claude Code 2.1.323**

`Bash(PORT=* npm run dev)` is the kind of Bash allow rule that draws a start-up warning in Claude Code 2.1.323, because it has a `*` in a variable's value. The release added two other messages. One warns when a plugin's language server can't start, naming the server and what to check. The other is a one-time startup notice that names `CLAUDE_CODE_PERFORCE_MODE` when Perforce settings are found and the mode is off.